Lucía built two small checks for her Claude Code plugin. The first writes a result to a file and the second reads it. Sometimes the second finds nothing there, and she cannot see why.

Her design matches a common pitfall named in the advanced reference of plugin-dev's hook-development skill (anthropics/claude-plugins-official): assuming hook order. Hooks are the checks Claude Code runs on events, and they run in parallel, so the reader may start before the writer has saved anything.

```bash
# BAD: Assumes hooks run in specific order
# Hook 1 saves state, Hook 2 reads it
# This can fail because hooks run in parallel!
```

The reference advises keeping hooks independent. It notes that sharing state through temporary files works only for sequential hook events, such as PreToolUse followed by PostToolUse, and not for parallel hooks. Lucía should make each check self-contained or place them on sequential events.